**Questions that accept more than one pick (Claude Agent SDK)**

Some of Claude's clarifying questions allow several selections, such as asking which sections to include, while others, such as asking for an output format, can be set up for one. An application on the Claude Agent SDK learns which kind it has from a per-question flag in the `AskUserQuestion` tool input. A value of `true` means that the interface should let the user pick multiple options. The flag is named `multiSelect`:

```json
"multiSelect": true
```